**To erase the description on a federation rule, can I simply leave the field out of my update?**

Leaving it out keeps the current text. The Claude API's Update Federation Rule endpoint treats the three cases of `description` differently. Omit the field and it stays unchanged. Send a string of up to 2000 characters and it replaces the existing description. Send `null` and the description is cleared:

```json
{"description": null}
```

After clearing, the field is stored as an empty string, not as null. One condition applies to rules on GitHub Actions, GitLab, Buildkite, Terraform Cloud or Google: if the stored `match` doesn't yet constrain tenant identity, a description change must include a conforming `match` in the same request.